**Refreshed or static: telling vaulted MCP credentials apart**

Refresh behavior is what separates the two ways of storing MCP access in Claude Managed Agents (beta). If a developer wants a credential that is refreshed automatically, the one to store in the vault is an MCP OAuth credential. If the MCP server is reached with a token that stays fixed, the vault stores it as a static bearer token. Both count as MCP credentials, and both live inside a vault, the Anthropic-managed container of secrets that sessions reference in `vault_ids`.